# Worked Example: Reading Two Sample Philosophies Against the algorithmic-art Checklist

In Anthropic's algorithmic-art skill (anthropics/skills repository), an algorithmic philosophy is a written aesthetic movement that Claude then expresses as p5.js code. The skill lists five ways a philosophy can manifest, and two of its samples show them in use.

**Computational processes and mathematical relationships.** "Field Dynamics", whose theme is invisible forces made visible, constructs vector fields from mathematical functions or noise.

**Noise functions and randomness patterns.** "Organic Turbulence", whose theme is chaos constrained by natural law, drives flow fields with layered Perlin noise. Multiple noise octaves create turbulent regions and calm zones.

**Particle behaviors and field dynamics.** Thousands of particles follow vector forces in "Organic Turbulence", and their trails accumulate into density maps.

**Temporal evolution and system states.** Particles in "Field Dynamics" are born at edges, flow along field lines and die at equilibrium or boundaries. The visualization shows only their traces.

**Parametric variation and emergent complexity.** Color in "Organic Turbulence" emerges from velocity and density.

A philosophy must also emphasize algorithmic expression, emergent behavior, computational beauty and seeded variation.

Craftsmanship is a further requirement. The skill says that the text must stress several times that the final algorithm should look as though it took countless hours, was refined with care and came from someone at the top of their field. It proposes repeating wording such as "painstaking optimization," "master-level implementation," "meticulously crafted algorithm" and "the product of deep computational expertise." "Organic Turbulence" closes in this vein, with parameters "refined through countless iterations by a master of computational aesthetics."

Both samples are condensed, as are the other three: "Quantum Harmonics", "Recursive Whispers" and "Stochastic Crystallization". An actual philosophy needs 4-6 substantial paragraphs.